An operator who upgraded self-hosted Claude Managed Agents and now wants to go back might reach for the older version's instructions, since that version is the destination. For a deployment with workload authorization grants, the beta mechanism that obtains OAuth access tokens for agents calling protected MCP servers, that is the wrong place to look. The complete procedure for undoing the upgrade is in the documentation inside the archive of the release being abandoned.